**What Link Support handles**

Link Support (https://support.link.com/topics/link-agent-wallet) is the contact for the payment side of a purchase that Claude Duet makes with Link, Stripe's digital wallet. It covers Link account problems, approval problems, payment-method issues, duplicate or incorrect payment amounts, an unrecognized Link payment, and a payment authorization that remains pending after a failed purchase. Claude Duet is a research preview for Pro and Max plans in the US.